A separate workspace with the feature turned off is where a company sends Claude requests from customers who aren't eligible for Enterprise Frontier Safeguards (EFS). Those customers don't receive EFS through that company. The separation follows from how the feature is scoped: once a workspace has EFS on, it covers all of that workspace's requests. Offering EFS to customers, with safety data in a bucket held by the company or the customer, is in beta.